CloudTrail `Encrypt` or `Decrypt` calls on a customer-managed key (your own key in AWS KMS) begin to appear once the key takes effect for an Enterprise Frontier Safeguards workspace on Claude Platform on AWS, a beta feature. Their number won't equal the number of requests sent to the workspace, as there isn't one call per request. What you can verify is the caller: the key policy allows the AWS service principal `aws-external-anthropic.amazonaws.com`, and each call from outside your team should show it in `userIdentity.invokedBy`.